# Four misconceptions about tool `type` dates on the Claude API

Anthropic-provided tools often exist under several `type` strings. The relationship between those strings differs by tool.

**"The older web tools are obsolete."** Web search and web fetch versions are keyed to capabilities, and the earlier ones are still current. Dynamic content filtering arrives with `web_search_20260209` and `web_fetch_20260209`. The option to bypass the cache arrives with `web_fetch_20260309`. Response-inclusion control arrives with `web_search_20260318` and `web_fetch_20260318`. Pick by the feature you need.

**"The newest text editor type suits every model."** Here the target model settles it. Claude 4 and later models use `text_editor_20250728`, and earlier models use `text_editor_20250124`.

**"One tool search type replaced the other."** `tool_search_tool_bm25_20251119` and `tool_search_tool_regex_20251119` share a date because they are two algorithms from the same release. Neither supersedes its sibling. You can also write `tool_search_tool_bm25` or `tool_search_tool_regex` with no date, and each resolves to its latest dated version.

**"Computer use is available only as a beta."** `computer_toolset_20260801` is stable and requires no beta header. It succeeds two beta versions, which are available on the models listed for them: `computer_20251124` with the header `computer-use-2025-11-24`, and `computer_20250124` with `computer-use-2025-01-24`. Computer use is a client tool in all three versions, so your application executes the calls. Browser use has no such history, because `browser_toolset_20260801` is its first version.